A data-analytics vendor offboarded a manufacturer from Enterprise Frontier Safeguards (EFS) on Claude Platform and saw `programs.efs` on the user profile turn `null`. Later the field had a value again, and the vendor's monitoring flagged the offboarding as failed.

An explanation is that the manufacturer applied for EFS itself and Anthropic approved that application too. Removing the platform's eligibility mark doesn't end the approval of the customer's own application. In that situation `programs.efs` (`Programs.Efs` in the C# and Go SDKs) can keep its value or regain it.

For such a customer, moving the traffic is what ends EFS through the platform. The vendor's monitoring should confirm that the manufacturer's requests go through the workspace without EFS, still carrying the user profile ID, and shouldn't rely on the field staying empty.